`demand-letters/` and `matters/` are separate folders in the litigation-legal plugin of Anthropic's claude-for-legal repository, and the plugin gives three reasons for the split. First, not every demand letter rises to a tracked matter: small-dollar payment demands and routine collections don't need a row in the matter log. Second, every demand letter follows the same workflow shape whether or not it later becomes a matter. Third, when a letter does become a matter, the matter's `matter.md` file cross-links back to the letter, so the drafting history stays with the letter.